To work with Claude Science (beta), a scientist opens a chat either in the Claude desktop app or in Claude on the web. A scientist who normally uses Claude Code can't bring the same setup there for now, because Claude Code doesn't yet support Claude Science plugins.